Looking for a way to upload one big file, a developer at a bakery franchise prepares 90 new shop names and a table that assigns 450 Claude projects to shops.

The work goes through the project tag endpoints of the Claude Admin API (beta, header `ce-project-tags-2026-10-09`), where each request names one project or adds one value. Under `https://api.anthropic.com/v1/organizations/apps`, the job makes 90 calls to the first endpoint and 450 to the second:

```
POST /project_tag_keys/{project_tag_key_id}/values
POST /projects/{claude_project_id}/tags
```

That is 540 write requests, and all of them count toward the organization's Admin API rate limit, so the job should be paced with that limit in mind instead of firing everything at once. When a project needs several tags, one request to set tags can name up to 64 tag keys, removals included, which avoids a separate call per tag.